**Automating a desktop app that has no API**

A logistics company books freight through an old desktop program that offers no programming interface. A developer there wants Claude to work the program itself and is choosing which tool version to build on.

The fit on Claude Platform is Claude's computer use tool, which has a toolset version named `computer_toolset_20260801`. Setting it up involves four things: configs, member tools (the individual tools inside the toolset), batch actions, and a `toolset_name` on results. The developer should plan the integration around all four, including the code that handles results, since `toolset_name` appears there.

The setup details and an API support section are on the computer use page, which the developer can fetch as Markdown:

```bash
curl https://platform.claude.com/docs/en/agents-and-tools/tool-use/computer-use-tool.md
```